**`{seconds}` and the two no-result answers to `wait`**

`{seconds}` is the placeholder in `No news. The wait ended after {seconds} seconds.`, the text that Anthropic recommends for answering a `wait` call when the message has no late result and a call is still running. It stands for the whole seconds that the application held the call, meaning left it unanswered, and it's `0` if there was no hold. When the message has no late result and leaves no call running, the recommended `content` in async tools (Claude Messages API) is `No call is running.` instead.